**How do I get my dataset into Claude's code sandbox if it can't download anything?**

I wanted Claude's code execution tool to fetch my CSV from a URL, but apparently that won't work. How is data supposed to get in, and how do results get out?

Fetching from a URL fails because the code execution tool on the Anthropic API runs Python in Docker containers that have no network access. That restriction makes the Files API the primary channel in both directions. To bring data in, upload your CSV with the Files API and reference its file ID in your message. To take results out, download the files Claude generates, such as plots, through the Files API as well.